The `-p` flag tells each `docker compose` command which project to act on during a no-gap change to a Claude Enterprise MCP tunnel, when an old and a new Compose project coexist on one host. The names come from two shell variables:

```bash
OLD=$(docker compose config | sed -n 's/^name: //p'); NEW=mcp-tunnel-$(date +%s)
```

Later commands select a project with `-p "${NEW:?}"` or `-p "${OLD:?}"`. Run every step in the same shell, from the install's deployment directory.